# How to Order Your Checks When a Zoom Virtual Agent Web Embed Fails

These steps follow the hard guardrails and chaining links of `virtual-agent/web`, a skill in the partner-built Zoom plugin for Claude, published in Anthropic's knowledge-work-plugins GitHub repository.

**1. Validate policy before business logic.** Confirm the page's Content Security Policy (CSP) and its script host policy. The skill's wording is: "Keep CSP and script host policy validated before debugging business logic." Your application's own rules are examined only after that check.

**2. Confirm that SDK calls wait for readiness.** Calls to the Zoom Virtual Agent web SDK should sit behind a readiness gate. The skill names two ways to build that gate, `zoomCampaignSdk:ready` or `waitForReady()`.

**3. Look for early control calls.** Search the code for `show`, `hide`, `open` and `close`. None of the four may be called before the SDK has initialized.

**4. Follow the chain if the question lies outside the embed.** The skill points to a different skill in the plugin for each neighboring area:

| Topic | Skill to use |
|---|---|
| Product-level architecture and drift checks | parent virtual-agent skill |
| Contact Center web context | contact-center/web |
| OAuth or REST for backend workflows | oauth and rest-api |

The skill also links to its own troubleshooting file, `troubleshooting/common-issues.md`.